**How does a self-hosted Claude Managed Agents server prove who it is to my assertion callback?**

It uses the method in `inference.credentials.assertion.auth.type`, which is required with the `oauth_exchange` credential supplier for a model gateway. The callback is the HTTP endpoint that returns a signed assertion. There are two methods:

- `mtls` requires `auth.cert_file`, the path of the server's client certificate, and `auth.key_file`, the path of that certificate's private key.
- `bearer_file` requires `auth.token_file`, the path of a file that holds the bearer token.

This fragment uses example paths:

```yaml
inference:
  credentials:
    assertion:
      auth:
        type: mtls
        cert_file: /etc/cma/client.pem
        key_file: /etc/cma/client-key.pem
```

All three file settings take paths, and none has a default.